**Credentials for List Connector Requests**

List Connector Requests (`GET /v1/organizations/connector_requests`) in the Claude API accepts two kinds of key. The first is an Admin API key with the `read:connectors` or `read:org_audit` scope. The second is a Compliance Access Key with the `read:compliance_org_data` scope, and that scope is accepted only while the Compliance API is enabled. The endpoint lists members' requests for connectors in claude.ai's connector directory and is part of the Connectors API, in beta for Claude Enterprise organizations only.